A manufacturer runs two plants on different shift patterns, and its operations lead worries that one plant's hours will leak into the other's numbers. A friend with a single factory wonders whether buying a second one next year will break her setup.

The `onboarding` skill of the Claude for Manufacturing plugin addresses both. A multi-site plant is configured per site, with shared values inherited. The skill states the risk plainly: getting this wrong means one plant's shift boundary is silently applied to another.

A single-site plant still gets one site block, named `(default)`. Because that block exists from the start, adding a second site later changes nothing about how the first is read. Site inheritance is documented in the skill's `reference/config-profile.md` file.